`claude plugin install` gives more information in Claude Code 2.1.277 and later when it is run on a plugin that is already installed. If the marketplace offers a newer version of that plugin, the command says so, and it names the command that performs the update:

```
claude plugin update
```